Monthly API credits from a Claude Max, Ultra, or Team plan can run out without interrupting work. If the linked Claude Console organization has purchased credits or auto-reload, usage continues and draws from those. If the organization is invoiced through Anthropic sales, usage beyond the credits is billed as usual.